If an R8 or ProGuard build fails to pick up the Anthropic Java SDK's rules by itself, a developer can copy them manually. Normally that step is unnecessary, since both tools should find and use them without help. The rules in question are keep rules, needed because the SDK relies on reflection, and they sit in a configuration file published with the artifact `anthropic-java-core`.